Giving a software project something like persistent "memory," as Anthropic's Founder's Playbook puts it, is a matter of writing project-specific context and instructions into markdown. When the Agent SDK runs in a directory, it picks up that material automatically, and Claude Code receives it as project-level instructions. The files that do this job are named CLAUDE.md.